**Sharing one token allowance across a Claude agent loop**

To give an entire agent loop a single token allowance, instead of capping each turn separately, the Claude API lets the model see how much is left and adjust its work to fit. Reasoning, tool calls, tool results and written text all draw from it. Nothing enforces it deterministically, and an allowance that is too small risks skipped steps or an early finish. This mechanism is the task budget.